How large a request to the first-party Claude API can be depends on the endpoint that receives it. The Files API accepts the most, at 500 MB. The Message Batches API allows 256 MB, Messages and Token Counting requests allow 128 MB, and the beta Sessions, Agents, and Environments endpoints allow 32 MB. A 200 MB request, for example, fits the Message Batches limit but exceeds the Messages limit. Going past any of these ceilings produces a 413 `request_too_large` error.